**Where does the Common Room weekly prep skill keep its guidance for odd situations, like a meeting that got cancelled?**

That guidance is in a reference file, `references/briefing-guide.md`, listed by the `weekly-prep-brief` skill of the Common Room plugin in the anthropics/knowledge-work-plugins repository. The file covers three areas: guidelines for structuring briefings, prioritization logic, and how to handle edge cases. Cancelled meetings and new accounts with no data are the two edge cases the skill names as examples of what the file addresses.